Trusting your project in Claude Code doesn't automatically cover a different git repository that sits inside it. If a submodule or a cloned repository within the project has its own skills, Claude Code can leave them unloaded until you grant trust to that inner repository on its own. The sign that this has happened is the message `that repository isn't trusted yet`.